Order history shows which customers bought which items and at what time. For that reason, an owner using Anthropic's Small Business plugin needs neither a CRM nor a payments connector to meet a skill requirement phrased as "a CRM, a payments connector, or a storefront." The requirement is met by a storefront alone, which in this plugin is either the Shopify or the Square connector.